**Updating a session's `agent` while workflow runs are open**

The session's `agent` field (`Agent` in the C# and Go SDKs) can't be updated in Claude Managed Agents (beta) while any workflow run is open, even a paused one. The request returns 400 with `error.details.error_code: "workflow_run_open"`. If it also carries other fields, such as `budget`, the whole request is rejected. Wait until every run has its `workflow_run.status_ended`, or ask the agent to stop its runs. Updating the underlying agent is still accepted during this time, and the session keeps its own copy.